Progressive disclosure is the filesystem-based pattern in which Claude loads only the parts of an Agent Skill that a task requires. An effective Skill uses it appropriately: additional details move out of `SKILL.md` into separate files when needed, and references to those files go just one level deep. In a BigQuery Skill, `SKILL.md` points to `reference/finance.md`, `reference/sales.md` and `reference/product.md`, so a revenue question leads Claude to read only the finance file.